**Deciding on a spend limit increase request**

Turning down a request for a higher spend limit is a POST to `/v1/organizations/spend_limit_increase_requests/{spend_limit_increase_request_id}/deny`, which gives back a `BetaSpendLimitIncreaseRequest`. Granting it is a POST to the matching `/approve` path, and that response has its own type, `IncreaseRequestApproveResponse`. With the Anthropic TypeScript SDK, pass the request ID and a parameters object to the beta methods `deny` or `approve` on `client.beta.organization.spendLimits.increaseRequests`.

```ts
// Turn down
client.beta.organization.spendLimits.increaseRequests.deny(spendLimitIncreaseRequestID, { ...params })
// Grant
client.beta.organization.spendLimits.increaseRequests.approve(spendLimitIncreaseRequestID, { ...params })
```